**Q: Finding Grafana dashboards and folders via API: which filters?**

Use `GET /api/search`. The grafana-api skill in Anthropic's claude-tag-plugins repository lists these parameters for it:

- `query`
- `type`, either `dash-db` or `dash-folder`
- `tag` and `folderUIDs`, both repeatable
- `starred`
- `dashboardUIDs`
- `limit`, which can be at most 5000
- `page`
- `sort`, either `alpha-asc` or `alpha-desc`

A request can combine several of them, as this one does:

```
GET /api/search?type=dash-db&limit=5000&sort=alpha-asc
```

A companion endpoint in the Grafana HTTP API, `GET /api/search/sorting`, returns the sort options that are available.